Only one Mythos version gets automatic summarizing of long conversations on both Bedrock listings: Claude Mythos 5.1. Amazon Bedrock pairs it with Mythos 5, while Amazon Bedrock (bedrock-runtime) pairs it with Mythos 5.2. All three versions are available together on Claude Models on Google Cloud (Anthropic managed), and Claude Platform on AWS names no Mythos model at all. The feature in question is threshold compaction, which is in beta on each of these platforms.